**I assumed the nCino MCP only searches documentation. It can't see my actual configuration, right?**

That's mistaken. Searching nCino help documentation is one of its uses, but the nCino MCP also lets Claude inspect the configuration in your nCino environment. The Claude marketplace listing names Apex classes, flows, FlexiPages, validation rules, feature flags and system properties as examples of what can be inspected. An administrator troubleshooting unexpected behavior could, for instance, ask Claude to look at a validation rule or check a feature flag through conversation, rather than clicking through the console to locate it.